**How to turn off dynamic filtering on Claude's web fetch tool**

Dynamic filtering lets Claude write and run code that filters fetched webpages and PDFs before they reach the context window. It is part of `web_fetch_20260209` and later versions of the web fetch tool, and it works with Claude 4.6 and later models and Claude Mythos Preview.

The feature affects zero data retention (ZDR). Web fetch is ZDR eligible, subject to restrictions on Covered Models. However, `web_fetch_20260209` and every version after it are, by default, not eligible for Legacy ZDR or EFS ZDR, and dynamic filtering is the reason.

To disable the filtering, add `"allowed_callers": ["direct"]` to the tool definition. This Python SDK request does so with Claude Opus 5.6:

```python
import anthropic

client = anthropic.Anthropic()

response = client.messages.create(
    model="claude-opus-5-6",
    max_tokens=4096,
    messages=[
        {
            "role": "user",
            "content": "Summarize https://example.com/article",
        }
    ],
    tools=[
        {
            "type": "web_fetch_20260209",
            "name": "web_fetch",
            "allowed_callers": ["direct"],
        }
    ],
)
print(response)
```

The same setting applies to `web_fetch_20260309` and `web_fetch_20260318`. Expect a trade-off: dynamic filtering reduces token consumption by discarding irrelevant material, and that saving goes away when the feature is off.

A `client.messages.create` call is a Messages API request, and `/v1/messages` with the `web_fetch` tool is the endpoint that web fetch's data handling terms cover. Content that the tool fetches comes back in the API response. The `allowed_callers` setting controls dynamic filtering, and the tool's HIPAA status remains not eligible.